**Q: Before I let m5-onboard flash my M5Stack board I'd like to read the code. Which file does what?**

The m5-onboard skill in Anthropic's cwc-makers plugin lists seven scripts under `scripts/`:

- `onboard.py` is the main orchestrator.
- `detect.py` handles port discovery and chip ID.
- `fetch_firmware.py` queries the M5Burner API and downloads firmware.
- `flash.py` wraps esptool.
- `install_apps.py` pushes `.py` files into `/flash/`.
- `smoke_test.py` checks I2C, the LCD, the speaker and the buttons.
- `mpy_repl.py` holds shared serial/REPL helpers for paste mode, hard reset and boot-log capture.

Two files sit under `references/`. `hardware_signatures.md` maps chip and I2C fingerprints to model and firmware, and `uiflow2_nvs.md` documents NVS (non-volatile storage) keys with their types and failure modes. The executable scripts live in a local clone of `moremas/build-with-claude`, which `/maker-setup` creates.